# Design note: varying effort per turn in a coding assistant

**Context.** Our assistant holds long conversations through the Claude Messages API. Some turns are routine and others are hard. Effort (`output_config.effort`) trades capability against token use, and we want to adjust it during a conversation without losing the prompt cache.

**Mechanism.** A per-message `output_config` changes the effort level mid-conversation and preserves the prompt cache. Among our candidate models, Claude Fable 5.1 and Claude Opus 5.5 support it. Claude Sonnet 5.6, Claude Haiku 5.5 and Claude Opus 5 support it on supported platforms, so we must confirm the platform before relying on it for those three.

**Constraint: do not disable thinking.** Two candidates reject the combination:

- Claude Haiku 5.5 fixes effort for the conversation when `thinking: {"type": "disabled"}` is set. Sending a per-message `output_config.effort` at another level fails with a 400 error, and per-turn changes require adaptive thinking.
- Claude Opus 5 returns a 400 error for disabled thinking alongside a per-message effort change, and also at `xhigh` or `max` effort. Leaving out `thinking`, or sending `thinking: {"type": "adaptive"}`, avoids it.

**Level policy for Claude Fable 5.1.** The model offers all five levels. Conversations open at `high`, its default and recommended start. The most capability-sensitive agentic and coding turns go up to `xhigh` or `max`. Routine or latency-sensitive turns drop to `medium` or `low`, but only once our evals show that quality holds there.

**Output limit.** On Claude Fable 5.1, `max_tokens` is a hard cap on thinking and response text combined, so we set it to a large value for `high` and above.